Claude Tag admins share most Bundle management in claude.ai with organization owners: both roles create, edit, and delete Bundles. The two differ on one action. When a channel rule applies a Bundle to channels by name, deleting that Bundle takes an organization owner. Channel managers and on-call members have a narrower part, making limited changes to some Bundles. These are the people to ask when the Claude Tag API (beta, Claude Enterprise organizations only) can't change a Bundle's contents.